A karaoke app has Claude write parody lyrics and highlights each piece as it arrives, adding a space after every piece. Singers see words broken apart on screen.

In a streamed Claude Messages API response, text comes in fragments that need not match word boundaries. A fragment can start or stop mid-word, as this event shows:

```sse
event: content_block_delta
data: {"type": "content_block_delta","index": 0,"delta": {"type": "text_delta", "text": "ello frien"}}
```

Two fields matter. The `delta` has type `text_delta` for a `text` block, and its `text` should be appended exactly as received. The `index` names the `content` block being updated, matching that block's position in the final Message's `content` array. The app should keep one buffer per `index`, concatenate with no added spaces, and split into words only afterwards.